**Claude apps gateway sessions and data sent to Anthropic**

A signed-in Claude apps gateway session in Claude Code has three flows to Anthropic switched off: usage analytics, error reporting and survey ratings. Survey ratings are the responses to the session quality survey, the "How is Claude doing this session?" prompt. The gateway credential itself is what disables these flows. Claude Code offers no setting that turns any of the three back on for such a session.